# Which tool output answers your question? A TypeScript Agent SDK guide

Each tool in the TypeScript Agent SDK has its own output type. This guide matches common questions to the fields that answer them.

**How many findings did Claude report, and what level did it pass?** Read `count` and the optional `level` in `ReportFindingsOutput`, the result of the `ReportFindings` tool. The level echoes what Claude passed: `"low"`, `"medium"`, `"high"`, `"xhigh"` or `"max"`. The tool needs Claude Code v2.1.196 or later, and because SDK versions track the bundled Claude Code version, that means an SDK release with the same patch number or later.

**Where is a problem, and how does it fail?** Every item in the echoed `findings` array has `file`, `summary` and `failure_scenario` strings. `line`, `short_summary` and `category` are optional.

**How serious is a finding, and what happened to it?** Three optional fields cover this:

- `severity`: `"important"`, `"pre_existing"` or `"nit"`
- `verdict`: `"CONFIRMED"` or `"PLAUSIBLE"`
- `outcome`: `"fixed"`, `"skipped"` or `"no_change_needed"`

**What does a project contain?** Use the `project_info` result of the `Projects` tool. Beside `name`, `description` and `instructions`, it lists `docs` by `path` and `created_at`, and may include `files` and `sync_sources`.

**How full is the project's knowledge?** Compare `knowledge.knowledge_size` with `knowledge.max_knowledge_size` in that same result.

**What sits inside an MCP directory resource?** Turn to `ReadMcpResourceDirTool`, whose `resources` entries give `uri`, `name` and optional `mimeType` for direct children. A mimeType of `"inode/directory"` marks a subdirectory, and `error` holds a readable message if the server couldn't list the directory.